Anika paid for a full year of Claude Pro in spring, and by summer she wants more usage. She fears losing the months she already paid for. She also moved apartments recently.

When someone moves from an annual Pro plan to the Claude Max plan and the remaining annual Pro balance is greater than the Max price, the remaining balance becomes an account credit applied to future subscription costs. There is a condition: the billing address used to buy Max must match the previous subscription's billing address. Anika's move matters here. If her billing address has changed, she needs to cancel her Pro subscription, wait until its end date, and only then sign up for Max with the new address.